A team may need Claude Tag to read pages directly, because answers drawn from search results aren't enough for the task. The hosts that serve those pages must then be allowed. For a Slack channel whose sessions run in an Anthropic-hosted environment, meaning a sandboxed compute configuration that Anthropic hosts, the admin assigns an environment that permits those hosts. The reason is that the environment's network access setting governs pages opened with Claude's built-in fetch tool.